# Worked example: a Monte Carlo run on an acquisition model

Among the example prompts in the `creating-financial-models` skill, a custom skill in Anthropic's claude-cookbooks repository, is this one:

> "Run a Monte Carlo simulation on this acquisition model with 5,000 iterations"

A Monte Carlo simulation in this skill runs thousands of scenarios with probability distributions in order to model uncertainty in key inputs.

**What the prompt supplies.** The figure of 5,000 sets the number of iterations and falls within the range the skill calls typical, 1,000 to 10,000. Two further inputs are required: probability distributions for the uncertain variables, and assumptions about the correlation between variables.

**What comes back.** The output contains a probability distribution of valuations, with confidence intervals at levels such as 90% and 95%. A statistical summary gives the mean, median and standard deviation. Risk metrics include VaR (value at risk) and the probability of loss.

**What is checked.** According to the skill, its model automatically performs statistical validation of Monte Carlo results. That is the last of five listed quality checks, the others being balance sheet balancing, cash flow reconciliation, circular reference resolution and sensitivity bound checking.

**How it relates to risk management.** Two of the skill's five risk management practices, considering correlation effects and providing confidence intervals, correspond to an input and an output of this run. The remaining three are to identify and quantify key risks, to use probability-weighted scenarios, and to stress test extreme cases.